**Could my delegation tool do double duty, launching a subagent and also waiting for it?**

*I like small tool sets. This is for a Claude Fable 5.1 coding agent where the lead is meant to keep working while subagents run.*

The recommended design splits those jobs across two tools. One starts a subagent and returns immediately, so the lead agent isn't held up by the launch. The other is a separate tool that the lead can call when it wants to wait for a result. Waiting thus becomes something Claude Fable 5.1 can choose instead of something your harness imposes on every delegation. Alongside the two tools, pass each subagent's result back to the lead in a later `user` message once it's ready.